Doubling the length of an agent run on the Claude API tends to cost about four times as much, not twice as much. The extra turns are more numerous and also heavier, since each one carries the system prompt, the tool definitions and all the exchanges so far. Summed over the run, these ever-larger inputs make spend track approximately the turn count squared. The mechanism behind this curve is the resending of the entire growing conversation on every turn of an agentic task.